Anthropic's Claude Cowork product guide describes Claude Cowork as "built for the work, not just the answer." The guide sets this against most AI tools, which it calls conversational. In its account, a person using such a tool asks a question in a chat window and receives an answer, and the job of turning that answer into a deck, a doc, a spreadsheet or a sent email stays with the person.